Getting the Zoom SDK's DLLs into the output folder of a Windows .NET build is handled by a post-build step in the partner-built Zoom plugin's guide to SDK wrappers and GUI integration. The source pattern is `$(SolutionDir)sdk\x64\bin\*.dll`, the destination is `$(OutDir)`, and the tool that performs the copy is `xcopy` with the `/Y` flag:

```batch
xcopy /Y "$(SolutionDir)sdk\x64\bin\*.dll" "$(OutDir)"
```